Entering from the bottom of the model × effort grid (the table of Claude model tiers against effort levels) is defensible in two situations during a cost-reduction search. The first is steady-state tuning: the app already runs a current-generation model with a tuned prompt and is just being trimmed, in which case effort is swept downward and one probe of the next tier up at low effort is always added. The second needs two conditions together, a total budget of one or two cells and a round-0 diagnostic that reads "exception class".